**How to use the negotiation playbook in the contract-review sample**

Anthropic's Small Business plugin includes a contract-review skill whose SaaS example, a review of a made-up vendor agreement for a consulting firm, gathers its requests into a negotiation playbook. The playbook is a table with three columns: Flag names the troublesome clause, Ask states the change wanted, and Framing gives a sentence to say to the vendor. Two of its rows show how to work through it.

**Raising a liability cap that is too low**

1. Ask for a cap at 12 months of fees paid, or a fixed floor for data security incidents.
2. Open with the framing line: "We handle client data — we need the liability cap to reflect actual risk".
3. Offer the suggested language, which sets the vendor's total liability at the greater of (a) fees paid in the twelve months preceding the claim or (b) USD 50,000 for claims arising from data security incidents.

**Softening immediate termination**

1. Point to the clause: "Vendor may terminate this Agreement immediately upon Customer's material breach." The example marks it yellow, meaning negotiate if possible, because it leaves no chance to fix the breach, never defines "material," and could cut off data access mid-project.
2. Ask for a 15-day cure period.
3. Frame the request as: "We need a chance to fix issues before access is cut off".
4. Propose the wording: "...upon written notice and Customer's failure to cure such breach within fifteen (15) days."

The example states that it is not legal advice and directs binding decisions to an attorney.